At an insurance broker, a Conditional Access policy blocks any sign-in that works by typing a code on a Microsoft page, and the identity team keeps **Allow public client flows** switched off. The desktop administrator still needs employees to reach Claude through Microsoft Foundry with their own accounts.

The browser flow in Claude Desktop on 3P, which is Claude Desktop configured for a third-party inference provider, fits both constraints. It works with **Allow public client flows** disabled, and Conditional Access policies that block device-code sign-in do not affect it.

Setup has two parts. The administrator sets `inferenceFoundryAuthFlow` to `browser`. In the Entra ID app registration, the identity team registers this address under **Mobile and desktop applications**:

```
http://127.0.0.1/callback
```

Users then sign in through their default browser, see a confirmation page and switch back to the app without entering a code.